Understanding what its users want and need is one of Anthropic's purposes in running automated research interviews. The answers that people give in these interviews enable that understanding. They are gathered by a research survey tool that is powered by Claude and runs on the Claude Free, Pro and Max plans, called Anthropic Interviewer.